**Switching a request from the customer's bill to yours**

To move one Claude API request onto your own bill in Linked billing, a beta feature, edit the billing field and leave the customer's identity alone. Either drop `billing_policy` from the body or change its `bill_to` to `"self"`. The customer's profile ID still goes in `anthropic-user-profile-id` (`user_profile_id` in the Python SDK), so the request counts in that profile's usage. One exception applies: an organization that Anthropic has limited to billing customers can't pay this way and receives `linked_billing_required`.